**Reading plan usage as data instead of parsing text**

Priyanka maintains an internal coding assistant built on the TypeScript Agent SDK (`@anthropic-ai/claude-agent-sdk`). To draw a usage panel, she sends `/usage` and runs regular expressions over the text that comes back, and she would rather have real fields to work with.

The SDK already delivers that report in structured form. The `SDKAssistantMessage` that carries a `/usage` result has a `usage_report` property of type `SDKUsageReport`, with two top-level fields, `session` and `rate_limits`. She can read those directly and delete the regular expressions.

```typescript
import type { SDKUsageReport } from "@anthropic-ai/claude-agent-sdk";

function showUsage(report: SDKUsageReport) {
  console.log(report.session, report.rate_limits);
}
```

The type is exported by Agent SDK v0.3.273 and later, so an older install needs upgrading first. It is also experimental: its shape may change, so Priyanka keeps the code that reads it in one small module.